**Decision guide: relay or direct export for Claude apps gateway telemetry**

Claude Code sessions signed in to the Claude apps gateway through `/login` can deliver OpenTelemetry data in two ways. With the relay, the gateway forwards exports to the destinations under `telemetry.forward_to` in `gateway.yaml`. With direct export, available on developer machines running Claude Code v2.1.265 or later, a managed policy's `env` block names the collector in `OTEL_EXPORTER_OTLP_ENDPOINT`.

**Who controls the endpoint?** Direct export works only when the gateway delivers the endpoint. A team that can edit only an MDM profile or a local `managed-settings.json` stays on the relay, because the same variable set there doesn't redirect exports.

**How does the collector authenticate clients?** For direct export, put credentials in `OTEL_EXPORTER_OTLP_HEADERS` in the same `env` block. Sessions never present the developer's gateway session token to that collector. If `otelHeadersHelper` is set in any settings source, by an administrator or a developer, exports remain on the relay.

**How much must the policy configure?** Where the gateway already pushes telemetry variables, they handle enablement, selectors, and protocol, and the policy's endpoint replaces the pushed `<public_url>`. An `OTEL_*_EXPORTER` selector needs `otlp` only for a signal that no `forward_to` destination enables. Where the gateway pushes nothing, the policy must also set `CLAUDE_CODE_ENABLE_TELEMETRY=1`, the `OTEL_*_EXPORTER` selectors, and `OTEL_EXPORTER_OTLP_PROTOCOL=http/protobuf`.

**What happens at sign-out?** Direct exports depend on the sign-in. Once the developer signs out or signs in to a different gateway, exports to the collector stop, and Claude Code drops each remaining batch rather than sending it.